**When Claude Science acts with your full permissions on a machine**

If Claude can edit or delete anything your user account can touch on a Linux machine or an Apple silicon Mac, and its shell commands run outside any sandbox, that is how a Claude Science connection over SSH behaves. Those two kinds of machine are the ones SSH supports. You may also notice commands running without a confirmation prompt. That happens in **Auto** mode, where each command goes through an automated safety check before it runs and Claude doesn't ask you about it individually.